HIPAA readiness is one of two data handling statuses attached to data residency on Claude Platform, and data residency is eligible for it. The endpoint to which the status applies is `/v1/messages`, the Messages API endpoint, when it is called with `inference_geo`. That parameter selects where model inference runs for the request: `"us"` for US-based infrastructure only, or `"global"`, the default, for any available geography. Data residency itself is offered on select models rather than all of them.